A job that needs to start 600 sessions on Claude Platform has to spread its calls over more than a single minute, since the ceiling for this kind of call is 300 requests per minute per organization. The number is the rate limit on Claude Managed Agents create endpoints, a category whose examples are agents, sessions, and environments. It isn't one of the Messages API rate limits, so spare Messages API capacity doesn't raise it.